Getting an advisory firm's team up and running is the job of a guided setup that comes with Claude for Financial Advisors, an Anthropic offering. Firms that want to learn how that setup works, and which of their tools connect today, will find both topics covered in Anthropic's on-demand webinar titled "Inside Claude for Financial Advisors."